**I passed a `tools` array to the Claude API with the Python SDK. I assumed I'd have to scan Claude's reply text for a function name. How do I really tell that it wants to call my tool?**

Text scanning is unnecessary, because the request arrives in structured form. When Claude determines that a tool call is needed, the response's `stop_reason` is `"tool_use"`, and its content includes a block of type `tool_use`. That block holds three things: the tool's name, a unique `id` for the call, and the `input` arguments as structured data.

```python
# response is the return value of client.messages.create(...)
if response.stop_reason == "tool_use":
    for block in response.content:
        if block.type == "tool_use":
            print(block.name, block.id, block.input)
```

Keep the `id`, since the `tool_result` block that you send back must repeat it as `tool_use_id`.